Three tools appear under the "Tools" heading of a Claude marketplace entry for viewing lab test results, asking health questions, and getting nutrition plans. They are Health Summary, Biomarkers, and Health Action Plan / Meal Plan, with the last one counted as one tool. The entry that lists them is Function Health, which is aimed at Function members and can be added to Claude.